To bring AI-driven collaboration and productivity to its millions of users, Zoom draws on more than one model provider. Claude, from Anthropic, is one of several third-party models in the mix, an arrangement the company names its "federated approach." The product these models power is Zoom AI Companion, Zoom's AI assistant. Zoom calls itself an AI-first work platform, and Anthropic lists its case study about the company under the Claude Platform category.